An Admin API credential is what an app's back end needs in order to read its linked customers' usage in Claude Platform OAuth linked billing, a feature in beta. It is one of several credentials in this workflow, each tied to its own task. Status checks and the unlink endpoint use the operator service account's Workload Identity Federation token, unlinking through `auth.claude.com` uses the app's client authentication, and reading usage from server code uses the Admin API credential.